A messaging app suggests stickers as people type, matching each phrase against sticker descriptions by meaning. Suggestions that arrive late are useless, and the volume is enormous. The same company also wants a multilingual help center search where result quality carries more weight.

Both features use text embeddings, numerical representations of text, which Claude Platform developers get from an outside provider because Anthropic has no embedding model. Voyage AI by MongoDB offers a fit for each. `voyage-4-lite` is optimized for latency and cost, which suits the stickers. `voyage-4` is optimized for general-purpose and multilingual retrieval and balances quality with efficiency, which suits the help center.

Older configurations may name `voyage-3.5-lite` and `voyage-3.5`, the previous generations of `voyage-4-lite` and `voyage-4` respectively. All four models accept a 32,000-token context and support 256, 512, 1024, or 2048 dimensions, with 1024 as the default.